The ticket on a developer's board at a sports-ticketing company reads "deploy Claude as US Data Zone Standard, hosted on Anthropic." She is building a tool that writes event descriptions, and she cannot make those two settings go together.

The ticket asks for a combination that Claude in Microsoft Foundry does not offer. There are two deployment types, Global Standard and US Data Zone Standard, and their availability depends on the hosting option, meaning the infrastructure where inference runs:

| Hosting option | Deployment types |
| --- | --- |
| Hosted on Azure | Global Standard, US Data Zone Standard |
| Hosted on Anthropic | Global Standard |

She has two ways forward. Keeping US Data Zone Standard means choosing Hosted on Azure and one of the Opus, Sonnet, or Haiku models offered there. Keeping Hosted on Anthropic means deploying as Global Standard.